**Trying a server in a Claude chat before hosting it**

You may want to check your MCP server's connection, tool list and a real call from a Claude chat while the code still runs on your own computer. Entering `http://localhost:3000/mcp` as a custom connector's URL won't work, since Claude's connection starts on Anthropic's infrastructure and travels over the internet. The server can stay on your machine if you expose it through a tunnel. Claude Code needs no tunnel for a local server, because both run on the same machine.